A developer debugging a Zoom Meeting SDK app on macOS can begin by deciding which of four kinds of failure is at hand. The meeting may fail to join or start, delegate callbacks may have gaps, a custom UI may have regressed, or the code may have drifted from the SDK version. These four groupings come from the "macOS Common Issues" guide in the Zoom plugin for Claude, found under `partner-built/zoom-plugin` in the GitHub repository anthropics/knowledge-work-plugins.